Fatima, a test engineer, needs a fixture that simulates a Model Context Protocol (MCP) server telling its client that the database is unreachable. Her handwritten sample put the severity at the top level of the message, beside the method, and looked wrong.

The fitting MCP message is the log notification `notifications/message`, sent from server to client. For a failed database connection it looks like this:

```json
{
  "jsonrpc": "2.0",
  "method": "notifications/message",
  "params": {
    "level": "error",
    "logger": "database",
    "data": {
      "error": "Connection failed",
      "details": {
        "host": "localhost",
        "port": 5432
      }
    }
  }
}
```

Severity (`level`), the logger's name (`logger`) and the logged content (`data`) all sit inside `params`, with the host and port nested under `details`. Fatima labels the fixture as covering a deprecated feature, because this notification is deprecated as of MCP protocol version 2026-07-28; it remains in the specification for at least twelve months.